One shell command, built on the `ant.sh` install script, sets up the `ant` CLI for the Claude API on three platforms: macOS, Linux, and Windows Subsystem for Linux (WSL).

```bash
curl -fsSL https://platform.claude.com/install/ant.sh | sh
```

The script also serves as the updater. For an installation made with curl, running this same line again updates the CLI.